The volunteer board of a community gardening nonprofit asks its developer a direct question about the plant-care chatbot he's building on Claude Sonnet 5.6: how was the model tested for safety, and what did its maker decide before releasing it? So far he has only secondhand blog summaries to forward.

Anthropic answers this in a document called a system card. The system card records the safety evaluations and deployment decisions for Claude Sonnet 5.6, and it is published at https://www.anthropic.com/document/claude-opus-5-6-sonnet-5-6-system-card.

That link is what he should send the board, since it comes from Anthropic and addresses both halves of their question. It serves a different purpose from the migration guide, which is about moving code from an earlier model to Claude Sonnet 5.6 (`claude-sonnet-5-6`), and from the announcement, which is the model's launch post.